The Bloodwork plugin for Claude, which puts a person's blood test results in Claude, is made up of three parts. One is a connector, also named Bloodwork, that connects to `mcp.bloodwork.md`. The other two are skills: `bloodwork-own-results`, which reads the person's own results, and `bloodwork-reference`, which looks up blood tests in the Bloodwork reference.